**Declaring the `tools` capability in an MCP App view**

For Claude to call tools registered in an MCP App's view, the view's `App` object has to declare the `tools` capability. Calling `app.registerTool` ahead of `app.connect()` makes the view declare it on connection. Alternatively, supply the capability at construction by giving the `@modelcontextprotocol/ext-apps` `App` constructor this value as its second argument:

```ts
{ tools: { listChanged: true } }
```

Either approach resolves the SDK error `Client does not support tool capability`.